`AnthropicException` is the base class for the exceptions in the Anthropic C# SDK. Two of its subclasses cover failed calls. `AnthropicApiException` is thrown when the Claude API returns an error response, and `AnthropicIOException` is thrown when the SDK can't connect to the API. The SDK's other exceptions extend the same base, so a final `catch` on it picks up whatever the narrower handlers miss. In this example, `client` is an `AnthropicClient` and `parameters` is a `MessageCreateParams`:

```csharp
try
{
    var message = await client.Messages.Create(parameters);
}
catch (AnthropicApiException e) { Console.WriteLine(e); }
catch (AnthropicIOException e) { Console.WriteLine(e); }
catch (AnthropicException e) { Console.WriteLine(e); }
```